**An elliptic-curve CA above an RSA leaf in a tunnel**

Seeing two algorithms in one tunnel's chain is normal. The certificate authority (CA) uses ECDSA P-256 and lasts 5 years, while the server certificate uses a 4096-bit RSA key, carries a wildcard Subject Alternative Name (SAN) and expires after 90 days. The server certificate therefore runs out long before its CA does. This pair is what MCP tunnels on Claude Platform, in research preview, get from the setup component.